Sensitivity label blocking (beta, Claude Enterprise plans) can be tested in the Microsoft 365 connector with two items: a OneDrive or SharePoint file with a blocked Microsoft Purview label that doesn't apply encryption, and an email with a blocked label sent from another account. Allow a few minutes after labeling them and 30 minutes after changing the list. Then ask Claude to open both with the connector. Claude should explain that it can't show their content, or say that it can't find them.